Four coauthors are trading a methods draft by email, and nobody knows which attachment is current. The results they are describing came from a Claude Science chat run by one of them, Ingrid.

Claude Docs fits joint writing. In her chat, Ingrid asks Claude for a doc with a request such as: "Turn these results into a Claude Doc I can share with my lab." She then opens the doc and selects **Share** to invite her coauthors.

In Claude Docs, people with edit access can write at the same time, leave comments, and ask Claude for changes. One coauthor can tighten the results paragraph while another comments on the discussion and a third asks Claude to revise a passage.